# Timeline of a Run: Where Each Moment Lands in ASM

A single instrument run produces several timestamps, and the Allotrope Simple Model (ASM) does not keep them together. This timeline follows a cell-counting run on a Vi-CELL BLU, using the placements given by the field classification guide of the instrument-data-to-allotrope skill (Bio-Research plugin, `anthropics/knowledge-work-plugins` repository). Each timestamp is written in ISO 8601 format, for example `2024-01-15T10:30:00Z`.

**The run starts.** Its start time is saved in `analysis-sequence-document` under `analysis-sequence-start-time`. The operator, say "jsmith", is recorded in `analyst` at the `<technique>-document` level rather than in individual measurements. On a Vi-CELL BLU export, the column that maps to `analyst` is Analysis by.

**A sample is measured.** The measurement time goes in `measurement-document` as `measurement-time`. In the guide's Vi-CELL BLU table, the Analysis date/time column maps to `measurement_time`, and Sample ID maps to `sample_identifier`. The results follow the same table: Cell count is `total_cell_count`, Viable cells is `viable_cell_count`, Viability (%) is `viability`, and the two densities, Viable (x10^6) cells/mL and Total (x10^6) cells/mL, are `viable_cell_density` and `total_cell_density`.

**The run ends.** The finish joins the start in `analysis-sequence-document`, this time as `analysis-sequence-end-time`.

**The data is exported.** Export time has no standard field name in the guide; it is a custom field inside `data-system-document`, the document for software and file information.

Reviewer information, such as the guide's example value "Pending", is likewise kept in a custom or extension field.